**A family-tree importer that trusts every reply**

Census transcriptions go into a genealogy app, and JSON records of names and birth years come out. The import code passes each reply straight to its parser. It uses structured outputs, which tie a response to a schema, and it is moving from Claude Sonnet 5.5 to Claude Sonnet 5.6 on both the Claude API and Amazon Bedrock.

The importer needs a check before the parse. On Claude Sonnet 5.6, a response that doesn't match the schema, which is rare, can carry the stop reason `schema_enforcement_failed`. Claude Sonnet 5.5 never returns that value, so existing code has no branch for it. The app should read the stop reason first and treat that value as a failure. The same check belongs before running a strict tool call.

The Bedrock path differs: there the mismatch arrives as an error instead of the stop reason, so error handling must catch it.